# Code review: a Python model filter built on the Claude Models API

The function under review receives one parsed entry from the `data` array of `GET /v1/models` in the Claude API. It should pick Opus models that read PDFs and support the code execution tool.

```python
def eligible(model):
    caps = model["capabilities"]
    return (
        "opus" in model["id"]
        and "pdf_input" in caps
        and caps["code_execution"]["supported"]
    )
```

**Comment 1: do not parse the ID.** The `line` field states the model line (`haiku`, `sonnet`, `opus`, `fable` or `mythos`, with more possibly added). Claude Opus 4.5 and Claude Opus 4.6 both have `opus`. A `null` means that the model belongs to no line, and the `id` is not a basis for guessing one.

**Comment 2: key presence proves nothing.** Keys are always present for all known capabilities, so the `pdf_input` test passes on every model. Read the `supported` boolean. The same holds for `batch`, `citations`, `image_input` and `structured_outputs`. The `capabilities` object itself may be `null`.

**Comment 3: wrong `code_execution`.** The top-level entry says whether code running in the code execution tool can call the request's other tools, as in programmatic tool calling and dynamic filtering for web search and web fetch. The tool itself is reported in `server_tools.code_execution`. Avoid `server_tools.supported` here too: it is true when either web search or code execution is supported.

```python
def eligible(model):
    caps = model["capabilities"]
    if caps is None:
        return False
    return (
        model["line"] == "opus"
        and caps["pdf_input"]["supported"]
        and caps["server_tools"]["code_execution"]["supported"]
    )
```

**Remaining caveat.** A true value covers at least one version of the tool, not necessarily every version, and a supported tool can still be rejected for your organization.